Margit administers Claude for a logistics company on Claude Enterprise. Her team maintains a shared collection of plugins, and she wants one rule deciding how those plugins are installed across the company.

The Claude API has an endpoint for this, Update Plugin Marketplace:

```
POST /v1/organizations/plugin_marketplaces/{marketplace_id}
```

It sets the default installation setting of a plugin marketplace that the organization itself owns, passed in the body as `default_installation_preference`. Margit tries it first on the company's marketplace and it works. She then points it at a marketplace that belongs personally to a colleague, and the request fails with HTTP 403. That result is expected, because a member's personal marketplace cannot be updated through this endpoint. The endpoint is part of the Plugins API, which is open only to Claude Enterprise organizations. Claude Platform (Claude Console) organizations and organizations with HIPAA readiness enabled cannot use it.